**Configuring Microsoft Foundry for self-hosted Claude Managed Agents. Do I paste the whole endpoint hostname into the settings?**

Only the resource name goes in. Set `inference.provider` to `foundry`, and set `inference.foundry.resource` to the name of your Foundry resource:

```yaml
inference:
  provider: foundry
  foundry:
    resource: my-resource
```

The name is the first part of the resource's hostname, which has the form `<resource>.services.ai.azure.com`. For `my-resource.services.ai.azure.com`, the value is `my-resource`. Note the nesting: `resource` sits under a `foundry` key, which sits under `inference`.

This block belongs in the server's settings file. The credential is separate and comes from the server's environment, as either a Foundry API key or Microsoft Entra ID.